A developer maintains a recipe-planning web app with about forty Python modules that import `httpx`. Some of them build the HTTP client handed to Claude, and others call grocery-price services. She is moving from the `anthropic` Python SDK 0.x to 1.x and dreads touching every file.

Version 1.x moved its HTTP layer from `httpx` to `httpx2`, the maintained, API-compatible fork, so HTTP objects passed to the SDK must come from `httpx2`. One call can handle this for the whole application: `httpx2.alias_httpx()` makes `import httpx` resolve to `httpx2`, and `import httpcore` resolve to `httpcore2`, across the entire process. The forty import lines can stay as written.

```python
# very top of the entry point, before httpx or httpcore is imported
import httpx2

httpx2.alias_httpx()

import httpx  # httpx.Client is httpx2.Client
```

The call is meant for applications like hers. Libraries edit their imports.